A `server_tool_use` block in a Claude API response needs no `tool_result` from the developer, because the API runs server tools internally. That differs from a client `tool_use` block, which your code must execute and answer. The server tool's own result block, for example `web_search_tool_result` for web search, comes after the `server_tool_use` block within the same assistant turn, and the two are paired by `tool_use_id`. You see both the call and its result without handling execution.